**What can be written through Zoom GraphQL**

Changing Zoom data over GraphQL is fully supported for just one kind of object during the beta and partly supported for two more. The fully supported one is Users, which also has complete query support. The partly supported ones are Meetings and Webinars: reading them works in full, while mutations, the GraphQL operations that modify data, are only partly available. This is how the partner-built Zoom plugin in Anthropic's knowledge-work-plugins GitHub repository describes the Zoom GraphQL API.